**Isn't W3C trace context on by default?**

*I've always assumed OpenTelemetry comes with a propagator out of the box. For tracing Claude API calls through the Anthropic Java SDK, I planned to set only the tracer provider on the builder. Good enough?*

That assumption fails when you assemble OpenTelemetry for Java in code. Built that way, it registers no propagator, the component that writes trace context into request headers. A setup for tracing Anthropic Java SDK calls therefore names one explicitly on `OpenTelemetrySdk.builder()`, next to the tracer provider:

```java
OpenTelemetrySdk.builder()
    .setTracerProvider(tracerProvider)
    .setPropagators(ContextPropagators.create(W3CTraceContextPropagator.getInstance()))
    .buildAndRegisterGlobal();
```

`W3CTraceContextPropagator.getInstance()` supplies the propagator, and `ContextPropagators.create(...)` wraps it in the form that `setPropagators` takes.